**Q: We want to see how much each connector gets used from Office Agent. Does Claude's analytics API split that up by Office product?**

Yes. The beta organization Analytics API on the Claude platform defines two objects for this. `BetaAnalyticsConnectorOfficeMetrics` carries the Office Agent activity metrics for one connector on one day, and it breaks those metrics out by Office product. `BetaAnalyticsConnectorOfficeProductMetrics` covers a narrower slice: the same kind of Office Agent metrics, again for a single connector on a given day, limited to one Office product. Both objects are scoped to a connector. The similarly named types without `Connector` in the name describe a single user's Office Agent activity instead.